# Reconnect and Couldn't use notifications

**Reconnect** and **Couldn't use**, each followed by a connector's name, are notification texts for a scheduled run in Claude Desktop on third-party (3P). They mean that one of the task's connectors wasn't signed in, so the run continued without it. The user's own sign-in is treated differently. Where users sign in to a gateway, inference provider, or bootstrap server, an expired sign-in makes scheduled runs wait. The app notifies the user to sign in again, and the waiting runs start afterward.